**Four tiers, four effort levels, about eight eval runs**

Imagine four Claude model tiers and four effort notches. Scoring every pairing takes sixteen cells. Arrange the tiers as capability-ordered rows and the notches as low-to-high columns, enter at the upper-left corner, and move in a monotone path, and roughly eight cells are enough, because the count follows the sum of the two dimensions rather than their product. What the path skips is the costly corner. This route through the grid is the model × effort staircase walk.